**Self-test for administrators of customer-managed keys for Claude**

Customer-managed encryption keys (CMEK) are keys that an organization keeps in its own key management service for use with Claude. Answer each prompt before reading on.

**1. Name every reason the Encryption keys section can be absent from the Claude Console.**
There are three. The dropdown menu at the top of the Data retention page isn't set to **Organization**, the user's role doesn't include the section, or the organization doesn't have CMEK turned on. The dropdown is the one to try first.

**2. Suppose CMEK is off for the organization. Who turns it on?**
The organization's Anthropic account team does.

**3. Adding a key on claude.ai failed, and the cause has been fixed. Put these in order: Add, Add key, Continue, the checkbox.**
**Add key** comes first, then the checkbox, then **Continue**, then **Add**.

**4. In that retry, must the key details be entered from scratch?**
No. The dialog box that **Add key** opens holds the earlier details.

**5. An AWS KMS key is used with Claude Platform or Claude Enterprise. Which fields single out the expected access-denied errors that Anthropic's key checks leave in AWS CloudTrail?**
Three fields do, and they are matched together:

* `userIdentity.accountId` equals `915198916910`.
* `resources.ARN` equals `arn:aws:kms:<REGION>:<AWS_ACCOUNT_ID>:key/<KEY_ID>`, filled in for the key.
* `requestParameters.encryptionContext.associatedData` equals `Y21lay12YWxpZGF0aW9u`.

**6. Which of those three is specifically insufficient by itself, and why?**
The `associatedData` value is, because any caller is able to set it.